**Q: Does the diligence checklist feature in Claude's Private Equity plugin just hand back the same generic template for every deal?**

It doesn't. The skill in question is `dd-checklist` ("dd" is due diligence), and the Private Equity plugin's Claude marketplace listing says that it generates checklists tailored to three things: the target company's sector, the deal type, and the complexity. The checklists are described as comprehensive, covering all major workstreams. The skill also tracks them after creating them, with request lists and status tracking included. One of the plugin's sample prompts shows the kind of detail a user can supply: "Generate a due diligence checklist for a mid-market manufacturing acquisition."